The CLAUDE.md of anthropic-sdk-ruby makes matching the other SDKs the default for anything cross-SDK in the Anthropic SDK for Ruby. It lists environment variable and option names, header semantics, credential precedence, the non-streaming `max_tokens`/timeout guard, telemetry values and helper shapes. Its example of a helper shape is the accumulated stream returning the non-streaming `Message`. A contributor who diverges on purpose is asked to mention the divergence in the PR.